The purpose of citations on Claude Platform is to ground Claude's answers in documents that you supply. When the feature is enabled and Claude answers a question about those documents, the API returns the exact passages that support each claim. With those passages you can track where a statement came from, check that the answer is right, and present the supporting text to the people who use your application. The feature is stable, and all active Claude models support it.